A history search can turn up earlier nonconformance reports (NCRs) and still find no CAPA (corrective and preventive action) records showing how a fix performed. The claude-for-manufacturing plugin's NCR contract has the new report say two things then: that prior NCRs exist, and that nobody can judge whether a fix held. In field terms, `prior_ncrs_found` carries a number greater than zero while `recurrence` is set to `no_searchable_history`.